**What prompt caching is**

Prompt caching is a Claude Platform feature that lets developers cache frequently used context between API calls. Context here means the material an application sends to Claude as part of a prompt, such as instructions, documents or examples. The feature is effective when a developer wants to send a large amount of that material once and then refer back to it repeatedly in later requests. For long prompts, the result is lower cost and lower latency, latency being the delay before a response arrives.

When Anthropic announced the feature, it said customers could give Claude more background knowledge and more example outputs while cutting costs by up to 90% and latency by up to 85%. Both figures are upper bounds, and Anthropic stated them for long prompts.

Several of the uses Anthropic recommends follow this pattern of a large context that is consulted again and again. Conversational agents are one: caching lowers the cost and latency of extended conversations, especially those that carry long instructions or uploaded documents. Coding assistants are another. By keeping a summarized version of the codebase in the prompt, an assistant can improve its autocomplete and its answers to questions about the code.

Agentic search and tool use also appear on Anthropic's list. These workloads run through multiple rounds of tool calls and iterative changes, and each step typically requires a new API call. Anthropic says prompt caching can enhance performance in such scenarios.